One loop handles every failed call in a tool that turns drone photos and notes into roof-inspection reports: sleep, resend, and finally resend at the vendor's own expense. Roofing contractors normally pay for their own reports. The developer wants to know which failures deserve that loop.

With linked billing on the Claude API (beta), the answer depends on the error.

For 503 `overloaded_error`, retry with backoff. When the response includes a `retry-after` header, wait at least that long. The Claude API couldn't confirm whether it can bill the contractor, so it neither served nor billed the request.

For 429 `enforced_spend_limit_reached`, leave the loop. The vendor's organization reached its usage tier's monthly spend cap, so resending fails, including the fallback that the vendor pays for. The vendor must request a higher monthly spend cap or wait until the next month begins (UTC).